**A feature that works on Claude Opus 5 may not follow the request**

Say a service on Claude Opus 5 sets `output_config.format` for its responses and marks its tools `strict: true`. Both settings belong to structured outputs. Whether they can stay after the switch to `claude-fable-5-2` depends on the organization. In one kind of organization, Claude Fable 5.2 lacks structured outputs even though Claude Opus 5 has them, so the developer deletes both settings and checks the output in code. That kind is an organization using customer-managed encryption keys, abbreviated CMEK.